**Q: How much of our Claude token usage is batch versus priority? Is there a filter for that?**

The `service_tiers[]` query parameter does this on `GET /v1/organizations/analytics/usage`, the Claude API's beta Get Token Usage By Dimension endpoint. It accepts six values: `batch`, `flex`, `flex_discount`, `priority`, `priority_on_demand` and `standard`. The filter narrows the report to the tiers you list, and `group_by[]=service_tier` breaks the values out per tier so that you can compare them.

```
GET /v1/organizations/analytics/usage?starting_at=2026-03-01T00:00:00Z&service_tiers[]=batch&service_tiers[]=priority&group_by[]=service_tier
```

`priority` and `priority_on_demand` are separate values, as are `flex` and `flex_discount`, so list each one you want. Send the request with an Admin API key or a key with the `read:analytics` scope. Organizations with HIPAA readiness enabled get a 400 error.